Hannah maintains an open-source file converter with hundreds of unit tests that call its helper functions directly. She plans to port it to another language and assumes those tests will tell her whether the port is correct.

The Claude Code Migration Kit's 00b judge-setup prompt says they cannot. A test that imports an internal function dies with the old language and has no way to see the new code, so it can't judge anything.

The prompt's rule for the judge, the harness that compares original and port, is that it runs against both implementations through the same external interface. That interface can be a CLI, HTTP, file I/O or an exported API. It is never the internals of the original language. For Hannah, this means driving both versions of the converter from outside, for example through the command line and the files they write.